**When the Models API gives me a retirement date for a model, is that date fixed?**

No. In the Claude API's List Models response (`GET /v1/models`), every model object carries a `retires_at` field, an RFC 3339 datetime string holding the retirement date as it is scheduled right now. The schedule may be revised at any point up to the actual retirement, so read the value again instead of storing it once and trusting it.

The field can also be `null`, which happens in two cases: the model's `lifecycle` is `active`, or no retirement has been scheduled. Code that parses `retires_at` needs to handle that `null`.